**An application thread pool that shuts down with the Claude API client**

Closing an Anthropic Java SDK client can shut down a thread pool that your code created. This occurs when the pool is an `ExecutorService` and you gave it to the client to run async requests and callbacks. Any other client or component relying on it would be left with a shut-down executor. Reserve a dedicated executor for the `completionExecutor` builder method, which the latest SDK version provides.